**Q: I'd like to change effort during a Claude conversation without paying for the whole prefix again. Is that possible?**

Conditionally, yes. The Claude Messages API has two forms of effort: top-level and per-message. A mid-conversation change to top-level effort can invalidate all or part of the prompt cache, because that setting shapes the rendered prompt. The per-message form keeps the cache when effort changes.

The condition is support: the cache is kept on the models and `thinking` settings that accept per-message effort, so don't assume it covers every configuration. Check that your model and your `thinking` setting accept it, then confirm the outcome after an effort change by seeing that `cache_read_input_tokens` remains nonzero in responses.